Tomás has inherited a half-finished Zoom App for a real estate agency and cannot work out the order in which the sign-in pieces talk to each other. The In-Client OAuth example in the Zoom plugin's zoom-apps-sdk skill, part of Anthropic's knowledge-work-plugins repository, sets out the sequence.

First, the frontend calls `GET /api/auth/challenge` on its own backend and receives `{ codeChallenge, state }`. Next it hands both values to the Zoom Apps SDK:

```javascript
const challengeResponse = await fetch('/api/auth/challenge');
const { codeChallenge, state } = await challengeResponse.json();

await zoomSdk.authorize({ codeChallenge, state });
```

That call makes Zoom show the user an "Authorize" popup. Once the user clicks "Allow", the `onAuthorized` event fires and carries `{ code, state }`. The frontend sends those two values to `POST /api/auth/token`, where the backend validates the state and exchanges the code and its stored verifier for an access token.